Oleksandr manages several workspaces in his robotics company's Claude organization. One team says that a grant request they had in place for their workspace is gone, and he wants to confirm that it was removed and by whom.

The Claude Compliance API activity feed has a type for this. `platform_clearance_workspace_grant_request_cleared` records that a workspace's clearance grant request was removed, and he can filter on it:

```
GET /v1/compliance/activities?activity_types[]=platform_clearance_workspace_grant_request_cleared
```

The activity carries `workspace_id`, the tagged ID of the workspace, and `grant_type`, the clearance grant type, along with the `actor` behind the removal. Two neighboring types record different events: `platform_clearance_workspace_grant_request_set` covers a grant request being created or updated, and `platform_clearance_workspace_program_request_cleared` covers the removal of a clearance program assignment.